**Which GUID goes in `client_id` when the pod asks Entra for a token?**

*I created an app registration for the Claude API, so I figured its client ID belongs there. AKS, Entra Workload Identity.*

Not that one. The `client_id` field names the caller, and the caller is your user-assigned managed identity. Its client ID is already in the pod as `AZURE_CLIENT_ID`, injected by the workload identity webhook. The app registration's client ID, written `<APP_ID>`, names the audience that the token is addressed to. In a Python request to the Microsoft Entra token endpoint, the two fields look like this:

```python
"client_id": os.environ["AZURE_CLIENT_ID"],
"scope": "api://<APP_ID>/.default",
```

Both values are called client IDs, but they are never interchangeable. Don't send `<APP_ID>` as `client_id`, and don't use `AZURE_CLIENT_ID` where `<APP_ID>` belongs.